A title, 5 to 8 questions and a set of fields for each result to report make up the starting suggestion for a new interview. To get it, a user describes the people to be interviewed and what should be learned from them. The questions can be checked and changed in the chat before the interview is saved. This is how an interview is prepared with Qode's Tracy AI Interviewer, a Claude marketplace plugin.